A risk detection review is the result of Claude Haiku 5.5 examining an agent session on a self-hosted Claude Managed Agents server for risky behavior. Reviews are stored in your database, and they outlast the sessions they describe. When you delete a session, its review is not removed with it and stays in the database.